**Sorting `fdis_`, `svac_` and `wrkspc_` IDs into a rule**

Setting up Claude API federation for an Azure Kubernetes Service (AKS) workload involves IDs with three prefixes. An `fdis_...` ID is the federation issuer and goes in `issuer_id`. An `svac_...` ID is the service account, placed in `"target": {"type": "service_account", "service_account_id": "svac_..."}`. A `wrkspc_...` ID fills `workspace_id`. Anthropic's example rule, which also has `name` and `match`, adds `"oauth_scope": "workspace:developer"` and a lifetime of 600 seconds. That lifetime times the returned Anthropic access token, refreshed by the SDK, rather than the Microsoft Entra token, and its field is `token_lifetime_seconds`.